**The rollback check in the Managed Agents prompt versioning tutorial**

The rollback check in the Claude Cookbook Managed Agents prompt versioning tutorial (April 7, 2026) reran only the billing tickets, pinned to version 1. It used the tutorial's Python helper `triage`, which opens a session on a given agent version and returns the parsed verdict for one ticket. The result was 4/5 correct, matching the original version 1 score. The notebook's default model is `claude-sonnet-5-5`.

```python
billing = [t for t in tickets if t["team"] == "billing"]
rerun = [triage(version=1, ticket=t).get("team") for t in billing]
print(f"billing tickets via version=1: {rerun.count('billing')}/{len(billing)} correct")
```